**Q: ZipRecruiter plugin for Claude: title search only, no filters, right?**

No, it does more than that. According to its listing in the Claude marketplace, the ZipRecruiter plugin searches by job title or by location, and a location search can cover jobs near you. It then narrows the results in five ways:

- salary
- distance
- remote or work from home
- part time or full time
- date posted

One of the listing's example requests shows several of these together. "Find remote customer service jobs that pay at least $20 an hour" names a type of job, restricts the results to remote work and sets a minimum pay level.